**One answer for the whole product**

Checking Claude Managed Agents (beta) feature by feature yields the same result on this data-handling point, because the status is set for every sub-feature at once. A session with a spend cap, known as a session budget, is treated no differently from the rest of the product. Managed Agents, with all of its sub-features, is not eligible for HIPAA.